**Hosted browser plus Claude toolset: who limits which hosts the browser can talk to?**

The provider does. When the browser toolset in the Claude Python or TypeScript SDK (beta) drives a browser from a hosted service, that provider controls egress (the browser's outbound connections) and the isolation of the host. An egress policy on your own infrastructure doesn't apply to the provider's machines.

On your side, that leaves one check on the browser's requests: the request hook in your driver. Before you run tasks, find out what the browser's network can reach. The answer matters most if you plan to enable `javascript_exec`, since a script can send a page's content to any address the browser can reach.